Twinkle Hub, a Claude marketplace listing for government open data, holds Taiwan's statute law with its full amendment history and with the reasoning that the legislature stated for each change. Its legal coverage of Taiwan also extends to judicial material in three forms: court judgments, constitutional interpretations and precedents.